**Does Anthropic normalize URLs when it compares my token's issuer with the one I registered?**

Don't expect any normalization. Workload Identity Federation requires the JWT's `iss` claim to equal the registered `issuer_url` byte for byte. Two values that differ only by a trailing slash, or only in scheme, are a mismatch, and the token exchange returns `401 authentication_error`. To see what your identity provider actually wrote, put the token in `$JWT` and print the claim:

```bash
jq -rR 'split(".")[1] | gsub("-";"+") | gsub("_";"/") | @base64d | fromjson | .iss' <<< "$JWT"
```

Then compare that output with `issuer_url` character by character, paying attention to both ends of the string.